**`source.application` in Inference hooks frames**

`source.application` names the Claude product that an Inference hooks request came from. It is an open string, not a closed enum. Common values are `claude-ai`, `claude-code`, and `cowork`. Connection tests and automatic circuit-breaker recovery checks use `config-test`. New values may appear, and the AI security server that returns allow or deny verdicts must not reject a request because of one it doesn't recognize. Inference hooks are available only to Claude Enterprise organizations.

```json
"source": {
  "application": "claude-ai",
  "client": "web"
}
```